**I'm pretty sure my prompt generator is failing, but the AbortError tells me nothing useful. How do I see the real error in TypeScript?**

When the async generator that feeds messages to `query()` throws, the TypeScript Agent SDK gives your loop an `AbortError` reading `Operation aborted` or `Claude Code process aborted by user`. Your generator's own error message isn't part of it. You have to capture that message inside the generator: put the body in `try`/`catch`, log what you catch, and rethrow it.

```typescript
async function* messages() {
  try {
    // yield your messages here
  } catch (err) {
    console.error("Prompt generator failed:", err);
    throw err;
  }
}
```

The log line shows the underlying error, and that error is the thing to fix.